The parsing reference of plugin-dev's plugin-settings skill illustrates a single-field update by incrementing an iteration counter kept in a `.claude/plugin-name.local.md` file. It reads the `iteration:` field from `FRONTMATTER`, the extracted YAML block, adds 1, rewrites that line into a temp file and moves the temp file over the original at `FILE`.

```bash
CURRENT=$(echo "$FRONTMATTER" | grep '^iteration:' | sed 's/iteration: *//')
NEXT=$((CURRENT + 1))

TEMP_FILE="${FILE}.tmp.$$"
sed "s/^iteration: .*/iteration: $NEXT/" "$FILE" > "$TEMP_FILE"
mv "$TEMP_FILE" "$FILE"
```